`stop_reason: "tool_use"` in a Messages API response signals a tool use request. With the computer use toolset (`computer_toolset_20260801`), that is the value returned whenever Claude acts on the desktop. The response content then holds one or more `tool_use` blocks. Each block's `name` is a member tool, meaning one individual action of the toolset such as `screenshot`, `left_click` or `type`, and each block carries `"toolset_name": "computer"`. One such block:

```json
{
  "type": "tool_use",
  "id": "toolu_017nJn3RgSCkTMwuZDb4uUov",
  "name": "screenshot",
  "toolset_name": "computer",
  "input": {}
}
```